**Adding someone to a workspace and seeing who belongs, in TypeScript**

Bringing a member into a workspace is a POST to /v1/organizations/workspaces/{workspace_id}/members, answered with a `WorkspaceMember`. The Anthropic TypeScript SDK names this method `add`, in full `client.organization.workspaces.members.add`. Finding out who already belongs is a GET on that URL, answered with a `WorkspaceMembersPage`, and it goes by `client.organization.workspaces.members.list`. In each case the workspace ID is the leading argument, with the params object after it.

```
// POST /v1/organizations/workspaces/{workspace_id}/members
client.organization.workspaces.members.add(workspaceID, { ...params })

// GET /v1/organizations/workspaces/{workspace_id}/members
client.organization.workspaces.members.list(workspaceID, { ...params })
```